Takeshi wanted his ticket lookup available in Claude Code from the first moment of a session, so he flagged it this way in his server's `tools/list` entry:

```json
{
  "name": "search_tickets",
  "description": "Searches the ticket tracker by keyword",
  "_meta": {
    "anthropic/alwaysLoad": true
  }
}
```

Later he expanded the description to 10,000 characters, and the ending stopped reaching Claude.

Claude Code applies two default limits to Model Context Protocol (MCP) tool descriptions. A tool that Claude loads through tool search, which defers definitions until needed, gets 16,384 characters. A tool that isn't deferred loads upfront and keeps the shorter limit of 4,096 characters (2,048 before v2.1.296). That happens, for example, when tool search is off, when the tool is marked to load upfront, or when its server is exempt from deferral. Takeshi's marked tool falls in that group, so he should trim the description and put critical details first.